**Q: I've done defense work at a firm for years. My understanding is that the litigation-legal plugin's defense framing leaves reserves to in-house people. Do I have that right?**

You do. The `/cold-start-interview` skill in anthropics/claude-for-legal marks reserves as in-house only within its defense framing. The other subjects of defense-side risk calibration are exposure, settlement authority and insurance coverage, and exposure is tendered to insurance where applicable.

The framing also fixes a posture for demands and discovery. Demand letters are things you receive and triage. Discovery is defensive, which the skill spells out as responding, asserting privilege and narrowing.